Claude Campus Conversations is the track of Anthropic's Claude campus program for STEM or humanities master's students who are passionate about ensuring AI has a positive impact on education and society. Its leaders host discussion groups and events with fellow students on the big questions in AI and society. They create spaces where students showcase and discuss their Claude builds, and they visit the Anthropic office and connect with the global ambassador community.